A game studio has spare build machines, and tools engineer Lindiwe wants her Claude agents to do their work on that hardware, where the studio's asset pipeline is already installed. She drives the agents from Java using Claude Managed Agents (CMA), on version 2.32.0 of the Anthropic Java SDK.

Self-hosted sandboxes are the matching feature. Version 2.33.0 of the Java SDK, released on 2026-05-19, added client support for self-hosted sandboxes in Claude Managed Agents, and it came with sandbox helpers. Lindiwe's first step is to raise the dependency to 2.33.0 or above and start from those helpers.

Memory for such sandboxes arrived separately. Version 2.57.0, released on 2026-08-19, added self-hosted sandbox memory together with Managed Agents web search config, so a project that needs it should target that version.